Claude Mythos 5 was released on June 9, 2026. Its lifecycle status is Active (verification required), where the qualifier means that only organizations verified through Anthropic's verification programs can use it. Retirement of Claude Mythos 5 will happen no sooner than June 9, 2027, which is one year after its release date.